**Flashcards: Developer API key settings and permissions in the Claude Console**

These cards cover Developer API keys, the secrets sent with requests to call Claude.

**Front:** Which setting stops new API keys everywhere in an organization, and who controls it?
**Back:** **Allow creating new API keys**, which an organization admin turns off on the Security page (`platform.claude.com/settings/security`).

**Front:** Which setting affects only keys scoped to the default workspace?
**Back:** **Allow creating new API keys in default workspace**, on the same page.

**Front:** **Create key** is disabled or missing, or the Console says you don't have permission. Whom do you ask, and what can they do?
**Back:** An organization admin. They can change your role, adjust the key creation settings, or create a service account key for your workload.

**Front:** Which personal keys can an organization developer create?
**Back:** Keys scoped to the organization, and keys scoped to a workspace where the developer is a member.

**Front:** What is special about the default workspace?
**Back:** It has no member list. Organization developers and admins can therefore create both personal keys and workspace keys there.

**Front:** Whom does a workspace key act as, and how long does it keep working?
**Back:** No one. It works in the workspace it was created in and stops when that workspace is archived.

**Front:** Is a workspace key right for a new integration?
**Back:** No, it is legacy. Use a personal or service account key. Those are tied to an identity and don't outlive the person or service account that owns them.

**Front:** When does the **Never** expiration make sense, and when is it unavailable?
**Back:** It fits a key kept in a secrets manager that you rotate yourself. Organizations with a maximum expiration policy aren't offered it.